The `multiagent_20261001` type gives a Claude Managed Agents (beta) agent two abilities that the `coordinator` type lacks. The agent can start workflow runs, in which a program it writes runs many agents in the background, and it can define subagents itself. Both types remain valid in the API, and both support delegation to subagents that you list and consultation of an advisor model. Amazon Bedrock differs: it takes only `coordinator` and has no advisor models.